An assistant offering hundreds of optional integrations and an agent still waiting on one MCP server share a problem: some tools are not usable when the conversation opens. Plugins and permissions granted mid-session create it too. On Claude API models with preserved thinking, like Claude Fable 5.2 or Sonnet 5.5+, changes to what was already sent invalidate later thinking blocks. Such tools can be left out of `tools` until the turn they become available, then appended with `defer_loading: true`. A `tool_addition` block inside an appended `role: "system"` message, under beta `mid-conversation-tool-changes-2026-07-01`, announces each arrival.